**Expert Network Call and Customer Reference Call Compared**

The `dd-meeting-prep` skill in Anthropic's anthropics/financial-services repository, part of its private-equity plugin, suggests five questions for an expert network call and five for a customer reference call. The two sets point in different directions.

| | Expert network call | Customer reference call |
|---|---|---|
| Opening topic | How the expert views the company's positioning in the market | How the customer found the company and why it chose it |
| Rivals | Who the strongest competitors are and why | What alternatives the customer evaluated |
| Assessment | What risks an investor should be aware of | What the company does well and where it could improve |
| Direction | The secular trends driving the space | How likely the customer is to renew or expand, and what would change that |
| Hypothetical | "If you were buying this business, what would you diligence most carefully?" | "If they raised prices 10-20%, how would you react?" |

The expert's questions concern the market and the investor's view of it, while the customer's concern its own buying decision and future behavior.

The skill's general interviewing notes sit alongside both lists. It recommends leading with open-ended questions, letting management talk, and then following up on specifics. Questions should be neutral, and the skill warns against leading the witness with phrasing such as "isn't it true that...". Notes should record body language and confidence levels, not just the answers given. The closing question is always the same: "What haven't we asked about that we should?"